**Block reads outside working directories**

**Block reads outside working directories** is a setting on the **Capabilities** page under **Organization settings > Desktop 3P** in the Enterprise Admin Console. In Claude Code in the terminal, it stops Claude's file tools from reading files that lie outside the session's working directories. Bash is handled differently: when a Bash command names such a path, Claude Code asks before running it.